It is late in the afternoon, and Hannah, an IT technician, gets a message from a contractor asking about his invitation to the company's organization. She has the invitation's ID and a terminal open, and she does not want to write a program for a single check.

One curl command against the Claude API does it. The Get Invite endpoint, part of the beta organization API, retrieves an invite by ID. Hannah sets `INVITE_ID` to the invite's ID, makes sure `ANTHROPIC_API_KEY` holds her API key, and runs:

```bash
curl https://api.anthropic.com/v1/organizations/invites/$INVITE_ID \
    -H 'anthropic-version: 2026-10-21' \
    -H "Authorization: Bearer $ANTHROPIC_API_KEY"
```

The first header is the optional `anthropic-version`, and the second carries the key. A 200 response contains the invite as JSON, a `BetaOrganizationInvite` object.